The workspace `members` endpoints of the Admin API cover three sensitive actions, meaning requests that a Claude Console organization should send with a short-lived access token holding the `org:admin` scope:

```
POST   /v1/organizations/workspaces/{workspace_id}/members
POST   /v1/organizations/workspaces/{workspace_id}/members/{user_id}
DELETE /v1/organizations/workspaces/{workspace_id}/members/{user_id}
```

The first line adds a workspace member, the second changes a workspace member's role, and the third removes a member from the workspace. Each one changes who has access.